**`ListMcpResourcesTool` output in the Claude Agent SDK for TypeScript**

`ListMcpResourcesTool` is the tool in the TypeScript Agent SDK that reports which MCP (Model Context Protocol) resources are available. Its result type, `ListMcpResourcesOutput`, is a plain array with no wrapping object. Every element carries three strings: `uri`, `name` and `server`. Two more strings, `mimeType` and `description`, are optional and can be missing from an entry.

```typescript
type ListMcpResourcesOutput = Array<{
  uri: string;
  name: string;
  mimeType?: string;
  description?: string;
  server: string;
}>;
```